**Q: There are two flavors of Claude on Google Cloud, Anthropic managed and Google managed. Does either offer a quicker-output option for Opus, and who decides the price?**

Both do, and the option is called fast mode. Anthropic launched fast mode for Claude Opus 5.6 on December 21, 2026 on Claude Models on Google Cloud (Anthropic managed) and on Claude Models on Google Cloud (Google managed). You turn it on with one setting:

```
speed: "fast"
```

Fast mode gives faster output at premium pricing on both offerings. On the Google managed offering, you put the setting on a Messages API request, and Google Cloud sets the prices, so look to Google Cloud for those rates.